# Walkthrough: widening the approval gate for a support inbox agent (Python)

A Claude agent answers tickets in a web inbox through the beta browser toolset class in the Python SDK. The team lead wants to approve each reply before it is sent.

The usual starting point gates two members, `GATED = {"javascript_exec", "file_upload"}`, and returns `True` for the rest. That misses the lead's requirement. Sending a message is done with ordinary members such as `type` and `left_click`, as are purchases and accepted terms, so `confirm` cannot single it out by name. The callable has to ask about those members as well.

```python
import json

from anthropic.tools.browser import BetaConfirmContext

ASK = {"javascript_exec", "file_upload", "left_click", "type"}


def shown(value: object) -> str:
    return json.dumps(value, ensure_ascii=True, indent=2)


def confirm(context: BetaConfirmContext) -> bool:
    name = context.member
    if name not in ASK:
        return True
    detail = shown(context.input.to_dict())
    page = context.tab_url
    where = shown(page) if page else "a tab with no URL"
    return ask_user(f"Allow {name} on {where}?\n{detail}")


browser = MyBrowser(
    backend,
    configs={"javascript_exec": {"enabled": True}, "file_upload": {"enabled": True}},
    confirm=confirm,
    url_policy=url_policy,
)
```

The `BetaConfirmContext` supplies `member`, `input` and `tab_url`. The input is converted with `to_dict()`, and the URL may be absent. `ask_user()` is the team's own function. This version remembers nothing, so the lead sees every click and every typed text, including harmless ones.

Three requirements sit outside the callable. `MyBrowser`, the driver, must implement both gated members, and `file_upload` also needs a `file_policy`. `javascript_exec` should be enabled only when egress rules hold the browser to the hosts the task needs. Finally, `navigate` is still approved by name, so the driver must refuse `javascript:` URLs, which a URL policy can do before `confirm` runs.